Workers in the self-hosted Claude Managed Agents Docker Compose stack run sessions in sandbox containers. The stack starts 10 of them, and each handles one session's container at a time. A session claims a free worker at creation, and if it never receives a message, it holds that worker for up to an hour. Once all 10 are occupied, tool calls from any other session wait until a worker is available.